To record meetings with Zoom Realtime Media Streams (RTMS), a developer is directed first to audio and video configuration in the Media Types reference, and later to material on gap-filled recording. To obtain meeting transcripts, the reading list ends with coverage of Whisper, Deepgram and AssemblyAI. The gap-filled recording material and the coverage of those three both live in one document, the AI Integration guide of the zoom-rtms skill in the partner-built Zoom plugin for Claude.